**root-cause-capa: personnel names come out by default**

The root-cause-capa skill in Anthropic's Claude for Manufacturing plugin removes operator and technician names by default when an internal 8D problem-solving report is redacted for a customer. Its reasoning is that the customer needs to know a work-instruction gap existed and has been closed, and does not need the name of the person on shift. It adds that once a name is in a document that leaves the building, nobody controls where it goes.